**Advisor threads in Claude Managed Agents: where a consultation's cost is recorded**

An advisor thread is the short-lived session thread that Claude Managed Agents (beta header `managed-agents-2026-04-01`) creates each time a working model consults its advisor, a more capable model named in the agent's `multiagent` roster. It is a real session thread, so it holds its own `usage`, and the consultation's cost is not folded into the primary thread's numbers. Its id arrives on the `session.thread_created` event. Retrieve the thread by that id and read `usage` to price the consultation.